Dana, a build engineer, doesn't trust a polite line in a prompt to keep translation agents from starting costly operations. She wants those operations blocked outright.

The Claude Code Migration Kit takes the same view and bans expensive operations by configuration, not by request. The bans, called denies, live in `templates/settings.json`. Dana, as the human running the migration, copies that file to the target repo's `.claude/settings.json` herself, and she does it before prompt 03, because the pilot run in Step 2 needs the denies live. Prompts 03 and 04 verify that the file exists and stop without it.

The denies stay active through Step 4, the compile step run by prompt 05. The test denies are then re-activated for the fix loops of Step 6, the behavior-matching step. `templates/settings.README.md` describes the arrangement.